`distinct_projects_created_count`, `distinct_projects_used_count`, `distinct_skills_used_count` and `shared_conversations_viewed_count` appear in `chat_cowork_unified_metrics.chat` in the List User Activity response (`GET /v1/organizations/analytics/users`; Claude Enterprise plan; `read:analytics` scope). Each one is the same measure as the identically named field in `chat_metrics`. What differs is the activity covered: these four record what happened while members had Chat and Cowork unified, Cowork's features inside claude.ai chat, turned on.